Before approving a sprint plan, a product manager for an online cooking school lists what the class app needs: camera, sound, text messages between students, saved lessons and drawing on shared content. He asks the engineers whether the React Native video library has a piece for each item.

For the Zoom Video SDK React Native wrapper, the partner-built Zoom plugin for Claude names the helper modules in its architecture guide. According to that guide, the helpers include:

- session
- user
- audio
- video
- share
- chat
- recording
- transcription
- phone
- CRC
- annotation
- subsession

His wish list lines up by name with video, audio, chat, recording, share and annotation. The engineers reach these modules through `useZoom()` or the handler, which the guide identifies as the parts of the wrapper that expose them.